Jonas, a DevOps engineer at a furniture retailer, renamed several IAM users last month. Now the ARN recorded as the creator of a container of agent memories on Amazon Bedrock matches none of his current users, and he needs a steadier way to tell who it was.

His value came from `created_by.iam_user_actor` in the `anthropic_beta_bedrock_memory_store` data source of the Anthropic Terraform provider, which retrieves a memory store, a named container for agent memories. That nested attribute has two read-only Strings. `arn` is the IAM user's ARN at the time of the request, and `iam_user_id` is the IAM user's unique ID. Renaming the user changes its ARN and not its ID, so Jonas should match on `iam_user_id`.

```hcl
data "anthropic_beta_bedrock_memory_store" "orders" {
  memory_store_id = "memstore_..."
}

output "creator_user_id" {
  value = data.anthropic_beta_bedrock_memory_store.orders.created_by.iam_user_actor.iam_user_id
}
```

`created_by` is null when no creator was recorded.